Claude Managed Agents on Amazon Bedrock (beta) get their skills from folders. A skill is a reusable, filesystem-based resource that gives an agent domain-specific workflows, context, and best practices. On this platform, supplying skills involves neither the Skills API, which is where custom skill bundles are otherwise uploaded, nor a GitHub repository mounted on the session.